**`sandbox.network.allowedDomains` and `allowManagedDomainsOnly`**

`sandbox.network.allowedDomains` is the Claude Code managed setting that holds a list of approved sites for local sessions, and developers can add their own entries to it. `allowManagedDomainsOnly` tightens this so that only the admin's list counts. Anthropic's enterprise guide to securing coding agents (November 23, 2026) attaches a warning: the list covers shell commands, so the WebFetch tool has to be limited separately, with permission rules of its own.